Ojas, one of Anthropic's inside sales reps, is the example that sales development leader Carl Johnson used to show how the company's buying agent changed a rep's work. The buying agent is a chat assistant built on Claude Managed Agents (beta) that answers prospective customers' questions and escalates some of them to reps. In his September 30, 2026 article, Johnson reported that Ojas used to exchange about 10 emails to close a deal and that, with the agent in place, it took about six.